Creating a Claude Tag Bundle credential involves no check of the secret against the outside service. A successful response from the Claude Tag API, which is in beta and limited to Claude Enterprise organizations, therefore doesn't show that the service will accept it. Test it yourself: wait about a minute, then go to a Slack channel where the Bundle is attached and ask Claude to use the service.